**We're designing an agent with a video-transcoding tool that takes ages. Do we have to choose between async tools and preserved thinking on the Claude API?**

You can use both. An async tool is a slow tool whose call you answer immediately with `status: "running"`, delivering the real output later. With preserved thinking, the conversation has to pass a prefix check, and both kinds of result pass it: the running result and the late one.

The risk lies in changing the history afterwards. Some edits can fail the check, for example editing a result that comes before a response with a thinking block. What happens after a failed check depends on the model, so look it up for the model you call. Plan on a hand-written loop too, because the SDK tool runner doesn't support async tools.